**Q: Which `display` value gives me Claude's raw, unsummarized thinking?**

None of them does. In the Claude API, `display` is the thinking setting that controls how much of Claude's reasoning you see in a response. Whichever value you choose, the raw thinking is not returned. When thinking text does appear in a thinking block, it is a summary that a different model wrote from Claude's full thinking, so trying other `display` values won't get you the original. Needing the raw thinking is rare. If your case is one of those, contact Anthropic sales at sales@anthropic.com.